**Where an MCP server states its name and version during discovery**

A Model Context Protocol (MCP) server answering `server/discover` can report its name and version in `_meta`, keyed by `io.modelcontextprotocol/serverInfo`. In the 2026-07-28 specification's example, `ExampleServer` version `1.0.0` does this while also giving model-facing `instructions`, a cache lifetime of 3600000 milliseconds and a `"public"` cache scope. The whole object is a `DiscoverResult`:

```json
{"resultType": "complete", "supportedVersions": ["2026-07-28"], "capabilities": {"tools": {}, "resources": {}}, "_meta": {"io.modelcontextprotocol/serverInfo": {"name": "ExampleServer", "version": "1.0.0"}}, "instructions": "This server provides weather and resource utilities. Prefer `get_weather` for forecast lookups.", "ttlMs": 3600000, "cacheScope": "public"}
```